Months after setup, a general counsel's negotiating positions have shifted. He wants to go through the setup questions again but fears losing the existing write-up without seeing what will change.

The cold-start-interview skill in the commercial-legal plugin of Anthropic's anthropics/claude-for-legal repository covers this case. If the team's practice profile is already populated and `--redo` was not passed, the skill tells Claude to ask first: "Looks like you're already set up. Want to re-run the interview? This will overwrite `~/.claude/plugins/config/claude-for-legal/commercial-legal/CLAUDE.md` (I'll show you a diff first)." To request the re-run outright, he uses the flag:

```
/commercial-legal:cold-start-interview --redo
```

A run with `--redo` re-interviews him and shows a diff, a comparison of the old profile with the new one, before overwriting the file.